**Support thread: "Which buckets are registered for us, and what do we run for a new one?"**

*An internal exchange at a platform that offers Claude with Enterprise Frontier Safeguards (EFS) and customer-held Amazon S3 buckets.*

**Support agent:** A customer wants to know which buckets are registered under their profile. Can we check?

**Platform engineer:** Yes. The Admin API lists them at `GET /v1/organizations/external_storage`. Look for the name External Storage, since that is what the API calls these buckets. With the Anthropic Python SDK, this prints their IDs:

```python
client = anthropic.Anthropic()

for storage in client.beta.organization.external_storage.list(
    user_profile_ids=["uprof_011CZkZCu8hGbp5mYRQgUmz9"],
):
    print(storage.id)
```

Put the customer's user profile ID in place of that example value.

**Support agent:** Three more customers asked the same thing. Do I need a call for each?

**Platform engineer:** The `user_profile_ids[]` filter holds as many as 10 IDs, so four fit in one call.

**Support agent:** One ticket has no profile ID. Should I leave that entry empty?

**Platform engineer:** No. An empty entry has its own meaning: it matches storage that we hold ourselves. Find the customer's ID first.

**Support agent:** The first customer also wants to set up an S3 bucket and asks which file to run.

**Platform engineer:** Exactly one: the file from the **Connect storage** dialog box, in its Create in AWS step. Our organization ID and their user profile ID are already written into that step's commands.